Nullable required properties guard against invented values in Claude structured outputs, the feature that makes Claude's output follow a JSON schema. Such a property stays in the schema's `required` list and also accepts `null`. Use this form whenever the input might contain no value for the property. If the property doesn't allow `null` and the input is silent on it, a supported model such as `claude-opus-5-6` might make up a value.